Priya runs IT for a twelve-person design studio and wants a quick trial of Claude on the studio's Google Cloud project. She has a service-account JSON key and needs each laptop's desktop app to use it. Claude Desktop on 3P with Google Cloud's Agent Platform (formerly Vertex AI) has a configuration key for this purpose: `inferenceVertexCredentialsFile`. The key is a string, available since version 1.2581.0, and it holds the full path to the service-account JSON file. When it is unset, Application Default Credentials are used.

Priya copies the file to each laptop and sets the key to that path. A service-account key is the simplest way to start and suits a proof of concept for a single team. It is also a long-lived secret on every device with no per-user identity in Cloud Audit Logs, so it is not recommended for broad rollout.